**Could someone lay out the order of operations for my own tools once `resumption` is enabled? I keep mixing up when results go back.**

For client tools on a Claude API request that enables Resumable Messages (beta, `resumption-2026-10-08`), there are three stages:

1. **Each pause:** return every complete `tool_use` block along with the other complete blocks. Attach no `tool_result` yet.
2. **`stop_reason` is `tool_use`:** execute the calls collected from all responses of the turn, except skipped calls.
3. **Results:** add a new `user` message containing one `tool_result` for each call you ran. Resumption stays on, and the token is dropped:

```json
"resumption": {"type": "enabled"}
```

A pause can also land inside a tool call. Never parse or run a call that is incomplete.